This morning a training coordinator at an insurance company onboarded a new team to Claude, and by afternoon their activity still doesn't show in the usage chart she asked for. That delay is expected. Analytics chat, the Enterprise plan feature in the analytics dashboard where Claude answers usage questions, isn't real-time. Its data is refreshed daily, and the underlying tables typically lag by one to two days. The date shown on each result reflects the most recent data available, so she should check that date whenever numbers look stale. A gap of one or two days is normal. If the data is more than two days behind, she should contact Support.